`SubscriptionsListenRequestParams` is the params type of a `subscriptions/listen` request in the Model Context Protocol (MCP) specification, version 2026-07-28. It has two fields, and both are required. The first, `_meta`, is a `RequestMetaObject` inherited from `RequestParams`. The second, `notifications`, is a `SubscriptionFilter` that lists the notifications the client opts in to on that stream.

```ts
interface SubscriptionsListenRequestParams {
  _meta: RequestMetaObject;
  notifications: SubscriptionFilter;
}
```